Code spans and code blocks are excluded from Claude Code's issue reference links. In an interactive session, Claude Code can make a mention like `owner/repo#123` clickable, but any reference that falls inside a code span or a code block stays plain text. Having the correct two-part form of owner and repository makes no difference there.